**Handover memo: looking after our Claude API account**

Priya,

You take over the Claude API account on Monday. These notes should save you some searching.

Our oldest budget spreadsheets mention "Build" and "Scale". Those were plan names, and Anthropic deprecated both on October 8, 2024. In their place came one standard feature suite, which was the offering formerly called Build, with additional features available through sales. If a team asks to "move up to Scale", the route is a conversation with sales.

For a quick look at our keys, open the Developer Console. The API keys page received two columns on December 4, 2024: **Last used at** and **Cost**. It also became sortable by any column, so I sort on **Last used at** to spot idle keys and on **Cost** to spot expensive ones. The Usage and Cost pages got the ability to group by API key the same day, which is how I split spending among projects.

When the clicking gets repetitive, consider a script. The Admin API, released on November 21, 2024, lets you manage an organization's resources programmatically.

One more tip. We have two organizations, and people mix up their keys. Any Claude API response settles the question, because on February 10, 2025, this header was added to all of them:

```text
anthropic-organization-id
```

Its value is the ID of the organization associated with the API key used in the request. Ask the developer to make one call and send you that value.

Good luck,
Tomas